**Worked example: one deal in the deal-tracker skill**

This example follows an imaginary deal, Project Harbor, through the deal-tracker skill from the investment-banking plugin in Anthropic's anthropics/financial-services repository.

An associate asks Claude to add the deal. The skill's Deal Setup step calls for a deal name or code name in the pattern "Project [Name]", so the entry is Project Harbor. The client field takes a seller or buyer name, and here it is the seller. Deal type must be sell-side, buy-side, financing or restructuring, and the associate picks sell-side. For role the choices are lead advisor, co-advisor or fairness opinion, and the bank is lead advisor. The entry is finished with deal size as expected enterprise value, the current stage, the assigned MD, VP, Associate and Analyst, and the key dates.

At the weekly deal review, the skill has Claude give five items for each active deal. Project Harbor's might read:

1. **One-line status update:** Marketing stage, on schedule.
2. **Key developments this week:** Teaser distributed.
3. **Upcoming milestones (next 2 weeks):** CIM (Confidential Information Memorandum) distribution.
4. **Blockers or risks:** Some non-disclosure agreements are still unsigned.
5. **Action items for next week:** The associate follows up on the unsigned agreements.

In the pipeline view, the deal should appear with its stage, size and likelihood, a combination the skill calls useful for revenue forecasting. Whatever buyers say about Project Harbor is written down as well. The skill says to keep notes on buyer and investor feedback because patterns in that feedback inform strategy adjustments.